**Analyzing Smartsheet timelines and graphing sheet data in conversation**

Someone who tracks projects in Smartsheet may want a project timeline analyzed, or a graph that sums up what a sheet contains. Both jobs can be handed to Claude as conversational requests, alongside the broader work of analyzing and managing Smartsheet data. The integration that makes this possible is the Smartsheet connector, which appears in the Claude marketplace on claude.com with an "Add to Claude" button.